**Removing a finished batch from the command line with an API key**

To remove a completed Message Batch from a shell, put the batch ID in `MESSAGE_BATCH_ID` and your key in `ANTHROPIC_API_KEY`, then run:

```bash
curl https://api.anthropic.com/v1/messages/batches/$MESSAGE_BATCH_ID \
    -X DELETE \
    -H 'anthropic-version: 2026-10-21' \
    -H "Authorization: Bearer $ANTHROPIC_API_KEY"
```

The `-X DELETE` flag selects the HTTP method, and the key travels as a bearer token. Cancel the batch beforehand if it is still running, since only finished batches can be deleted. This command calls the Claude API endpoint that the beta API reference names Delete a Message Batch.